**Reviewing a pull request: the author calls Claude Opus 5.6 from C# for a tricky math task but never enabled thinking. Should I flag it?**

There is nothing to flag. Thinking is always on for Claude Opus 5.6, Claude Sonnet 5.6 and Claude Opus 5.5, so a request through the Anthropic C# SDK gets it without the `Thinking` property. This request thinks:

```csharp
var response = await client.Messages.Create(new MessageCreateParams
{
    Model = "claude-opus-5-6",
    MaxTokens = 16000,
    Messages = [new UserMessageParam { Content = "Solve: 27 * 453" }],
});
```

Sending `ThinkingConfigAdaptive` instead is equivalent on these three models. What would deserve a comment is `ThinkingConfigDisabled` or a thinking budget, since each returns a 400 on them. To change depth, the author should set `OutputConfig.Effort`, which defaults to `medium` here.